# Questions about keeping a Claude API prompt cache warm mid-conversation

Prompt caching lets Claude reuse a processed prompt prefix, ending at a marker called a breakpoint, on later Claude API calls. Some ordinary changes within a conversation discard it.

**Can I send easy turns to a different model?**
You can, but the cache does not follow. Each model has its own cache, so routing one turn to another model string resets it.

**What about lowering effort for a simple turn?**
That depends on how it is changed. The top-level `output_config.effort` setting is rendered into the prompt itself, so a different value on the next request invalidates the cache. One option is to hold it steady for the whole conversation. The other is a per-message effort change, which preserves the cache; it is in beta and works only on models that support it.

**Does a tiny edit near the top of the prompt matter?**
Size is irrelevant. Any byte that changes above a breakpoint, from a timestamp to a different set of tools, causes a new cache write. Put dynamic information in the newest user turn and resend earlier turns exactly as they first went out.

**How would I notice that one of these had slipped in?**
Track the cache hit rate while optimizing costs and keep tracking it later. The Claude Console shows how tokens split between cache reads and writes. In code, log two usage fields from each response, as with Anthropic's Python SDK here, where `r` is the result of `client.messages.create`:

```python
print(r.usage.cache_read_input_tokens, r.usage.cache_creation_input_tokens)
```

Reads that stay at zero while writes recur indicate that the prefix is changing between calls.